Go developers start the Claude API quickstart by creating a module with `go mod init claude-quickstart`. They write the program in `main.go` and launch it using `go run .` from the project directory. Within the code, SDK identifiers carry the `anthropic` prefix:

```go
client := anthropic.NewClient()
```

That `anthropic` package is the Anthropic Go SDK. Installing it and importing it use one identical path that ends in `/v2`:

```bash
go get github.com/anthropics/anthropic-sdk-go/v2
```